`MaxTokens = 128000` is the setting that allows long output of up to 128k tokens in the Anthropic C# SDK. It goes on a `client.Messages` call, and the request should use the streaming path. On Claude 4+ models, 128k output is native. The request therefore carries no `output-128k-*` beta header, and it doesn't need the beta namespace.

```csharp
// Parameters for a client.Messages call on the streaming path
new MessageCreateParams {
    Model = "claude-opus-5-6",
    MaxTokens = 128000,
    Messages = [new UserMessageParam { Content = "Write the full report" }],
}
```